**How can I show someone that I completed AI Fluency for students?**

I passed the final quiz of AI Fluency for students on Claude Academy last week, and I'd like to show my academic advisor. I was planning to send a screenshot of my score. Is there something better than that?

**Answer:** Yes, send the verifiable link to your completion badge. Passing the final quiz of the Claude Academy course "AI Fluency for students", which takes a score of 80% or higher, adds a completion badge to your account. From your account you can view that badge and share a verifiable link to it. Since you have already passed, look for the badge in your account and give your advisor that link.